The upload succeeded, and now the developer of a board game rules helper is looking at the value that came back. Players will ask Claude many questions about the same rulebook, and the Go service needs some handle to save alongside each game.

With the Claude API's Files API, that handle is the `file_id`, the identifier that subsequent message requests use to reference an uploaded file. In the Claude API Go SDK, it is the `ID` field of the metadata returned by `client.Files.Upload`.

```go
// book is the opened rulebook file
meta, err := client.Files.Upload(ctx, anthropic.FileUploadParams{
    File: anthropic.File(book, "rules.pdf", "application/pdf"),
})
if err != nil {
    log.Fatal(err)
}
fmt.Println(meta.ID)
```

The service stores `meta.ID` with the game's record. The Files API is out of beta, and `client.Files` works with no beta header on Go SDK 1.65.0 or later.